Priya runs product marketing at a small furniture company. Getting the spring launch graphics right in Claude took her an afternoon. She pulled from the brand guidelines and the customer story, then sent follow-ups to adjust and improve the design until it met her standards. The summer launch is six weeks away, and she dreads repeating every correction from memory.

A skill fits her need. In Claude, a skill is a set of steps written down for Claude to follow. Once Priya is happy with a launch design, she can save the process behind it as a skill, so Claude can apply the same steps the next time she makes a launch design. She asks for it in the chat where she made the design, tells Claude to include the corrections she gave there, and saves the skill when Claude finishes.